An administrator who wants a principal unable to start, change, archive or remove sessions on Claude Platform on AWS needs four denies in IAM, covering the whole write side of `/v1/sessions`: `CreateSession`, `UpdateSession`, `ArchiveSession` and `DeleteSession`. Stopping a session is not fully closed off by them. For sessions running in a self-hosted environment, that ability remains with any principal that has been granted `ProcessEnvironmentWork`.